A beekeeping club's hive-log analyzer runs on the Claude API with a small testing budget. Repeating the entire eval, its suite of quality-scored tasks, enough times to see the noise would cost more than the treasurer approved.

The fallback is to run the repeats on a slice of the eval. What comes out is weaker and is labeled that way: a direction, such as "lower effort appears faster", and not a number to quote. A result from a single run is the other weak kind, and the write-up says plainly that it is only indicative.

Either way, a before-and-after result states how many tasks and how many runs stand behind it. A line such as "faster on a slice of 12 tasks, two runs per setup; direction only" tells club members how much weight the finding can bear.